**One vault, five credentials, three MCP servers on the agent. How does Managed Agents decide which credential goes to which server?**

By URL. Each Model Context Protocol (MCP) server in the agent's `mcp_servers` array has a `url`, and Claude Managed Agents (beta) looks in the vault attached to the session for a credential whose `mcp_server_url` refers to that same server. For a server declared at `https://api.githubcopilot.com/mcp/`, the credential must point at that endpoint. Watch the case where nothing matches: the session doesn't refuse to start. The connection is tried without authentication, and if the server requires authentication, the session reports a `session.error` event of type `mcp_authentication_failed_error`.